**Gateway configuration in the Claude desktop app: what it removes**

A gateway configuration in the Claude desktop app routes requests through an LLM gateway, which is a proxy that an organization runs between Claude Code and the model provider. The app reads it from the third-party inference configuration. While it is active, two things change. The environment selector stops offering Anthropic-hosted cloud environments. Remote Control, the feature that pairs a live session with a claude.ai account, is also unavailable.